**I saved new channel instructions in Claude Tag, but Claude is still following the old ones in the thread I've been using. Did the save fail?**

Probably not. In Claude Tag (Claude in Slack), a new custom instruction applies to sessions started after you save it. A thread that was already running keeps the old text, which matches what you're seeing. Every new thread reads the new text right away. At the channel's top level, Claude picks it up on the next channel message, when it replaces the channel's session. To check, start a new thread and ask Claude to repeat its admin instructions. If your edit is missing there, look at the field again, because it doesn't save as you type and has to be saved from the bar under it.